# How to Follow the skill-creator Core Loop

The skill-creator skill, in Anthropic's claude-plugins-official GitHub repository, gives Claude a repeating procedure for building or improving a skill with a user. Its `SKILL.md` closes by restating this core loop for emphasis. These are the steps Claude is told to take.

1. **Figure out what the skill is about.**
2. **Draft or edit the skill.** A new skill gets a draft, and an existing one gets edits.
3. **Run test prompts.** The runs use "claude-with-access-to-the-skill", meaning Claude with the skill available to it.
4. **Evaluate the outputs with the user.** Claude creates benchmark.json, runs the script `eval-viewer/generate_review.py` to help the user review the outputs, and runs quantitative evals.
5. **Repeat** until Claude and the user are both satisfied.
6. **Package the final skill** and return it to the user.

Files such as evals.json and grading.json have documented shapes. The `references/` directory, which holds the skill's additional documentation, contains `references/schemas.md`, and that file gives their JSON structures.

To keep steps from being forgotten, the skill asks Claude to add them to its TodoList, on the condition that it has such a thing. One item is spelled out for Cowork, where the skill asks for this entry specifically:

> Create evals JSON and run `eval-viewer/generate_review.py` so human can review test cases

The stated purpose of that entry is "to make sure it happens."